**Three clocks in linked billing**

Linked billing, part of Claude Platform OAuth (a beta on the Claude API whose endpoints, parameters and behavior can change), lets your app bill requests to a customer's Claude organization through a connection, the record that ties that organization to one of your user profiles. Three time spans shape the way there.

*Ten minutes for the `request_uri`.* This value comes from a pushed authorization request. It expires 10 minutes after you create it, and it works once. A person who opens an expired or spent one sees an error on the approval page, and the browser isn't sent back to your app. From your side, that looks the same as someone closing the approval page: no callback arrives, and you can't tell which of the three happened. The remedy is the same for all of them. Create a new pushed authorization request and send the person to approve again.

*Five minutes for the authorization code.* When the code exchange answers `unauthorized_client`, the code is still unused. Fix the app's setup in the Claude Console and exchange that same code again. A saved change can need a few minutes to reach `auth.claude.com`, so a second refusal calls for waiting and retrying. Should the code expire in the meantime, the customer has to approve again.

*About ten seconds for a new connection.* Connections usually work immediately, but one can take about 10 seconds after the code exchange. If a connection that young gets 403 `user_profile_billing_not_authorized`, wait until roughly 10 seconds have passed since the exchange, then send the request once more. This window is the exception to the general rule: repeating a request refused with `402` or `403` achieves nothing while the cause lasts.